**Supplying custom audio and video to a Zoom Video SDK session on Linux**

Injected video, injected microphone audio, a headless speaker and video preprocessing each have a slot in the join parameters of the Zoom Video SDK for Linux. An `IZoomVideoSDKVideoSource*` is assigned to `externalVideoSource`, an `IZoomVideoSDKVirtualAudioMic*` to `virtualAudioMic`, an `IZoomVideoSDKVirtualAudioSpeaker*` to `virtualAudioSpeaker`, and an `IZoomVideoSDKVideoSourcePreProcessor*` to `preProcessor`. The struct holding those four fields is `ZoomVideoSDKSessionContext`.

```cpp
void attach(ZoomVideoSDKSessionContext& context,
            IZoomVideoSDKVideoSource* video,
            IZoomVideoSDKVirtualAudioMic* mic,
            IZoomVideoSDKVirtualAudioSpeaker* speaker,
            IZoomVideoSDKVideoSourcePreProcessor* pre) {
    context.externalVideoSource = video;
    context.virtualAudioMic = mic;
    context.virtualAudioSpeaker = speaker;
    context.preProcessor = pre;
}
```